Stitching drone photos into a field map can take hours, and a farm-management assistant should never sit silent for more than 15 minutes. The developer wants a ceiling on how long Claude stays paused in one stretch.

With async tools on the Claude Messages API (Claude Opus 4.8 and newer), Claude pauses for a running tool call by calling the wait tool. That tool's optional `max_wait_seconds` property states the longest that one wait can last, as an integer number of seconds from `1` to `86400`:

```json
{ "type": "wait_20261101", "name": "wait", "max_wait_seconds": 900 }
```

Setting it starts no timer. The API tells Claude the value and doesn't enforce it; it keeps no connection open during a wait and measures no timeout. The farm application therefore runs its own clock and answers the `wait` call once 900 seconds have passed, whether or not the map is ready.